**My parser keeps breaking on Claude's replies**

*I wrote regexes to pull values out of whatever Claude sends back, and I'm tired of patching them. Can I fix the format of the response up front instead?*

Yes. The Claude Platform feature for this is structured outputs. You describe the response you want as a JSON schema, a formal description of the fields and their types, and you send that schema along with your request. Claude's response then follows the schema. The format becomes something you decide before the call, and your code reads named fields rather than searching through prose. Structured outputs are a stable feature and work on supported models such as `claude-opus-5-6`.